**`resource` and `base_url` on `Anthropic::FoundryClient`**

`resource` determines where `Anthropic::FoundryClient`, the Anthropic Ruby SDK client for Claude in Microsoft Foundry, sends its requests: they go to `https://{resource}.services.ai.azure.com/anthropic/`. `base_url` is the alternative for using another endpoint. Pass it instead of `resource`, or set the `ANTHROPIC_FOUNDRY_BASE_URL` environment variable. The client below sends requests to `https://example-resource.services.ai.azure.com/anthropic/`.

```ruby
anthropic = Anthropic::FoundryClient.new(
  resource: "example-resource",
  api_key: "my-foundry-api-key"
)
```